Last week a support engineer at an accounting firm could look at the console of the Claude panel in Excel on his Mac. Today inspection no longer works, and he has not changed any setting himself.

The debug command of Anthropic's claude-for-msft-365-install plugin warns that Office updates silently reset `OfficeWebAddinDeveloperExtras`. This setting is gate 1 of the three needed to inspect the Claude Office add-in on macOS, and it is what puts **Inspect Element** in the task pane's right-click menu. When inspection used to work and has stopped, the fix is to quit the Office app and run the commands again:

```bash
defaults write com.microsoft.Excel OfficeWebAddinDeveloperExtras -bool true
defaults write com.microsoft.Powerpoint OfficeWebAddinDeveloperExtras -bool true
defaults write com.microsoft.Word OfficeWebAddinDeveloperExtras -bool true
```

Because the reset gives no notice, the broken inspection may be his only clue.